Ravi coordinates a regional science fair, and his judges have been confirming by email for weeks. He needs one view of who is coming, on which date and to which hall, but the answers are buried in separate threads.

Claude can build an event tracker from those threads. Once the Gmail integration is enabled in the connectors directory and toggled on in the chat bar, Claude searches the inbox for the confirmation emails. It reads each response to find the details Ravi asked for, such as dates, locations and logistics, and structures all the answers into a spreadsheet.

Ravi's part is to describe the task: which emails to look for, which details to extract and what the tracker should contain. Claude Academy lists this use case as taking about 15 minutes.